**`/login` with an Anthropic-run gateway?**

*Quick one: we've been pointed at a public gateway endpoint that Anthropic operates. Can I sign in to it with `/login` in Claude Code, and if so, from which version?*

Yes. Support for Anthropic-operated public gateway endpoints was added to the `/login` command in Claude Code 2.1.206, which shipped on July 9, 2026. The change concerned public gateway endpoints run by Anthropic specifically, which is the kind you describe. Check your install with `claude --version`; if it reports 2.1.206 or newer, it includes that `/login` support, and if it's older, update Claude Code first.